Code that relies on a prefill (a final `assistant` message in `messages` for Claude to continue) has to change when it moves to the recommended replacements for two Claude 4.5 models, because those replacements reject prefills. Retirement timing on partner-operated platforms follows each partner's own schedule. On Anthropic-operated platforms, the model already retired is Claude Sonnet 4.5, and the deprecated one is Claude Opus 4.5.